Gwen runs three acquisitions at once and has turned on matter workspaces in the corporate-legal plugin of Anthropic's claude-for-legal repository. She wants to know where the contract list for one deal will be saved, and whether notes from her other deals could feed into it.

With matter workspaces enabled, the material-contract-schedule skill tells Claude to load the active matter's `matter.md`, which holds matter-specific context and overrides. Outputs are written to that matter's folder:

```
~/.claude/plugins/config/claude-for-legal/corporate-legal/matters/<matter-slug>/
```

On her second question, the skill's instruction to Claude is never to read another matter's files unless `Cross-matter context` is `on`. As long as that setting is not `on`, the schedule for one deal is to be built without reading the files of the other two.